**When I fetch a role through the Claude API's compliance endpoint, which part is the identifier and which part is the readable label?**

In the response from Get Compliance Role (`GET /v1/compliance/organizations/{org_uuid}/roles/{role_id}`), the identifier is `id`. It is a tagged ID string, for example `rbac_role_01SGBg3kEnZrdsVR2QmyJbvD`, the same kind of value that the `role_id` path parameter expects. The readable label is `name`, a string with the role name, such as "Organization Admin". A third string, `description`, holds the role description, such as "Full administrative access to organization settings and members". To request the role again, put the `id` value in the URL, since the path takes the role ID and not the name.